**Fixing `credential_auth_required`**

`credential_auth_required` is a `400` error from the Claude Tag API, which is in beta and open only to Claude Enterprise organizations. It answers a Bundle credential update that omitted the secret although the update needs it. Two kinds of update do: one that lets the credential match more requests, and one that changes another field of `auth`. Resend the same update with the secret included in `auth`, which the C# and Go SDKs call `Auth`.